An executive assistant uses Claude daily and would like it to work with the apps her office already runs on. She has heard there is a technical standard behind this, but she cannot find that name among the things to add.

In Claude, the feature is called Connectors. Under the Model Context Protocol (MCP), the open standard for linking language models to external systems, applications make their tools and data available through MCP Servers. The MCP Servers that users can instantly connect to in Claude are known as Connectors, and they provide a straightforward way to link Claude to work apps. Connectors are pre-built: she opens Claude, browses the available connectors and clicks to add them. Using them requires no coding.